**Can Propper find the renewal deadline buried in a contract?**

Yes, through extract-contract-dates, a skill in the Propper e-signature plugin listed in the Claude marketplace. It pulls every date, deadline and notice window out of an agreement and turns them into a dated list. A notice window is the period in which one party has to notify the other. The items named for the list include the effective date, the term and expiry, and auto-renewal together with the notice deadline that precedes it. For a contract that renews automatically, the list is therefore meant to show both the renewal and the earlier deadline for giving notice.